**Q: I just turned on OpenTelemetry tracing for the Claude API and changed nothing else. Are my prompts now being exported?**

They aren't. The default content mode, the setting that controls whether spans carry model prompts and responses, is Metadata only, written `metadata_only` in the Anthropic SDK. In that mode, prompts and responses stay out of your spans. What you do get is identifiers, timing, status, and token counts. Some text is exported too, namely text that you chose yourself: the names and descriptions of your agents and tools, and the names of your MCP servers. So a tool's description can appear in your observability platform under `metadata_only`, while the conversation with the model does not.